**Editing a skill that came from claude.ai**

To change a skill that Claude Code synced from a claude.ai account, make the update on claude.ai; the new version arrives with the next sync. Editing the local copy doesn't work as a lasting change, because Claude Code only downloads such skills and sends nothing back to the account. A later sync may overwrite or delete local modifications, including ones Claude made. This warning covers any file under `~/.claude/skills/synced/`.